Identifiers like `warn-dangerous-rm` and `block-console-log` show how a rule for Anthropic's hookify plugin should be labelled: in kebab-case, opening with a verb (warn, prevent, block, require or check), and describing the action in question. Each rule needs such an identifier, and it has to be unique. It goes in the required `name` field of the hookify rule's frontmatter, following conventions given in the plugin's writing-hookify-rules skill.

```yaml
name: block-console-log
```